**Q: We added a login restriction to our Claude Code policy and now a teammate who uses Amazon Bedrock can't start a session. I thought cloud providers were exempt. What happened?**

They're exempt only conditionally. When either `forceLoginMethod` or `forceLoginOrgUUID` is set in managed settings, Claude Code blocks at startup any session authenticated by `ANTHROPIC_API_KEY`, `ANTHROPIC_AUTH_TOKEN`, or `apiKeyHelper`.

Cloud provider sessions aren't affected unless one of those three credentials is also present, or an API key saved by an earlier Claude Console login is. Check your teammate's machine for either environment variable, for an `apiKeyHelper`, and for a key left over from a past Console login.